A library's fine calculator asks Claude Sonnet 5.5 for JSON in the prompt, as it can't use structured outputs. At `high` effort, replies often walk through the overdue days in prose before the JSON appears. The developer wants bare JSON but worries that more effort will inflate her token count.

On the Claude API, `xhigh` effort with adaptive thinking is worth considering. Effort is the main control for how much the model thinks. At `xhigh`, Claude Sonnet 5.5 does the working in its thinking and almost always replies with just the JSON.

For prompt-requested JSON, total output tokens remain roughly equal to `high`. The working has moved out of the response text and into the thinking.

The result is not guaranteed on every reply, so parsing the last JSON value from the `text` blocks remains useful. She treats `stop_reason: "max_tokens"` as a failure.